**Memo to a new teammate: what our Rust client for Claude rests on**

Welcome aboard. Our service calls the Claude API through Anthropic's Rust SDK, and you should know four things about it before your first change.

*Installation.* The crate is published on crates.io under the name `anthropic`:

```bash
cargo add anthropic
```

*Maturity.* The SDK launched in public beta on December 16, 2026. Until version 1.0, a minor release can include breaking changes. Please treat a minor version bump as a change that needs testing, even though the number looks harmless.

*What you should not rebuild.* At launch the SDK already had typed requests and responses, streaming, structured outputs, retries, pagination, and OpenTelemetry tracing. If you are about to write a retry loop or a page iterator around a Claude API call, check the SDK first.

*Credentials.* The SDK launched with three ways to authenticate:

- an API key
- Workload Identity Federation
- an `ant` CLI profile

Our choice among them can differ between a laptop and a deployed service without a change of library.

You may also hear that we are considering a cloud platform in place of the Claude API. That would not force us off this crate. At launch the Rust SDK also worked with Amazon Bedrock, Claude Platform on AWS, Claude Models on Google Cloud (Anthropic managed and Google managed), and Microsoft Foundry.